**Question:** Can I pull Safety Cases for just one customer? We hold their Enterprise Frontier Safeguards bucket, and our backend is PHP.

**Answer:** Yes. Because your platform holds the bucket, your team reviews that customer's Safety Cases, and you can narrow your Safety Case poll by passing the customer's user profile ID as a query parameter. In PHP it's `userProfileID`; the API name is `user_profile_id`, Java uses `userProfileId`, and C# and Go use `UserProfileID`.

The filter can miss a Safety Case, so a filtered list isn't proof that you've seen everything for that customer. To check, list Safety Cases without the parameter and match the customer's ID against `transcripts[].user_profile_id`, which PHP spells `transcripts[].userProfileID`.